**The delta and the exit code in `claude plugin eval`**

The delta (`Δ`) reported by Claude Code's `claude plugin eval` is the with-plugin score minus the without-plugin score. It is reported, but it never changes the command's exit code. Problems writing or publishing the HTML report don't alter the exit code either. A CI job that fails the build on the exit code is therefore not failed by a negative delta in itself. Plugin evals require Claude Code v2.1.269 or later.